Every month, the operations manager at an animal rescue rebuilds the same intake and adoption report from scratch. He would like to watch someone automate a task like his from start to finish, and he has about an hour to spend learning.

Anthropic's webinar "Cowork for Nonprofits" fits that hour. It is a one-hour session, available on demand, about Cowork, which Anthropic describes as Claude that you can hand off work to. In the session, a real nonprofit deliverable is built live with Cowork and then put on a schedule, so that next month's version is ready before anyone asks for it. Attendees are invited to come with a report their team rebuilds every month, which in his case is the intake and adoption report, and to leave knowing how Cowork can build it for them.